**Ticket thread: "I can't select `read:analytics` for my key"**

**From an organization owner**

I'm building a weekly usage email for team leads in our Claude Enterprise organization. It should show token cost and let leads handle requests for higher spend limits. I'm unable to choose the scopes for the Enterprise Admin API key myself. What am I missing?

**From the platform team**

That restriction comes from your role. A scope is one permission on the key, and organization owners may select only Compliance API scopes, on a key for their own organization. Those are `read:compliance_activities`, `read:compliance_user_data`, `read:compliance_org_data`, and `delete:compliance_user_data`, and they work only while the Compliance API is on. Your email relies on other APIs, so the request has to go to the primary owner, who can select any scope. The same route applies if you ever need a key for a different organization.

Here is what to ask for:

| Need | Scope | What it grants |
|---|---|---|
| Cost and usage figures | `read:analytics` | Token usage and cost reports from the Usage and Cost Analytics API, plus engagement, adoption, cost, and usage reports from the Claude Enterprise Analytics API |
| Current limits and requests | `read:spend_limits` | The limit that applies to each member, and members' increase requests, from the Spend Limits API |
| Acting on requests | `write:spend_limits` | Approving or denying increase requests, and setting or clearing per-user limits |

One key can carry scopes from several APIs, so all three fit together. Keep `read:spend_limits` on the list, since the write scope does not cover the read endpoints.